# Troubleshooting Claude Code startup: sign-in, Windows shell and MCP servers

**Symptom: `claude auth login` opens the browser flow, but the terminal never completes sign-in.**
The browser callback may be unable to reach localhost, which happens in WSL2, over SSH and inside containers. Claude Code 2.1.126 (May 1, 2026) changed `claude auth login` to accept the OAuth code pasted into the terminal for this case. On that version or later, paste the code into the terminal.

**Symptom: PowerShell 7 is installed on Windows, but Claude Code does not find it.**
Check how it was installed and run `claude --version`. Release 2.1.126 began detecting PowerShell 7 installed through the Microsoft Store, through an MSI without PATH, or as a .NET global tool.

**Symptom: on Windows, Claude defaults to Bash although the PowerShell tool is enabled.**
That was the earlier behavior. From 2.1.126, Claude treated PowerShell as the primary shell, on the condition that the PowerShell tool was enabled.

**Symptom: an MCP server stays disconnected after a brief failure at launch.**
MCP (Model Context Protocol) servers supply tools to Claude Code. Version 2.1.121 (April 28, 2026) made a server that hit a transient error during startup retry automatically up to 3 times instead of staying disconnected. The retry covered transient startup errors only.

**Symptom: a connected MCP server's tools are deferred behind tool search.**
The same 2.1.121 release added an option to the MCP server config. Put it in that server's entry:

```json
"alwaysLoad": true
```

With the value `true`, all tools from that server skip tool-search deferral and are always available.